**Ways to configure the Claude Models on Google Cloud (Anthropic managed) provider**

The Claude Models on Google Cloud (Anthropic managed) provider, which is the Claude API operated by Anthropic and billed through Google Cloud, has four configuration routes in Claude Desktop on 3P (third-party inference). It can be configured in the app itself, with MDM (mobile device management), with a bootstrap server, or in the Enterprise Admin Console.